**How the Go MCP weather server reports a failed tool call**

If the National Weather Service API cannot be reached, the tutorial weather server for the Model Context Protocol (MCP), written with the MCP Go SDK, does not pass the failure back through the handler's Go `error` value. That third return value is left as `nil`. The failure travels inside the tool result: a short explanation goes in an `mcp.TextContent`, and the `mcp.CallToolResult` is flagged with `IsError: true`.

```go
return &mcp.CallToolResult{
	Content: []mcp.Content{
		&mcp.TextContent{Text: "Unable to fetch detailed forecast."},
	},
	IsError: true,
}, nil, nil
```